`tokio` and `guzzlehttp/guzzle` are the companion dependencies in the install steps for the Anthropic Rust and PHP SDKs, two of the SDKs available for Claude Managed Agents (beta). In Rust, `tokio` is added with the `macros` and `rt-multi-thread` features beside the `anthropic` crate. In PHP, `guzzlehttp/guzzle` is constrained to `^7` and installed in the same `composer require` command as `anthropic-ai/sdk`.

```bash
# Rust
cargo add anthropic
cargo add tokio --features macros,rt-multi-thread

# PHP
composer require "anthropic-ai/sdk" "guzzlehttp/guzzle:^7"
```